**Markup that yields a `#141413` background**

For a Linked billing or sign-in button with a `#141413` fill, `#FAF9F5` words, a `#73726C` border and a `#262624` hover background, the element needs a second class:

```html
<a class="claude-button claude-button-dark" href="/claude/billing/link">
  <!-- Claude logo <svg> -->
  Link your Claude organization
</a>
```

Those values land in `--claude-button-fill`, `--claude-button-text`, `--claude-button-border` and `--claude-button-fill-hover` respectively. This is the dark Claude button of Claude Platform OAuth, currently a beta service, and the class that switches it on is `claude-button-dark`.